An engineer at a bike-rental company is sketching three interactions between an assistant and her backend: look up a price, book a bike when the pickup time is still missing, and hear about changes as they happen. She planned to invent a message flow for each.

The Model Context Protocol (MCP), specification 2026-07-28, already supports three message patterns that match:

1. **Request and Response** fits the price lookup. The client sends a request, and the server returns a result or an error.
2. **Multi Round-Trip Requests (MRTR)** fits the booking. The server needs more input from the client, for example through elicitation, before it can finish the request.
3. **Subscribe and Notify** fits the updates. The client subscribes to a stream of notifications, and the server sends them as they occur.

Every MCP implementation MUST support the message patterns, along with the base protocol and versioning.